An operations manager at a publishing house has been asked to bring her director one real figure showing how much faster an AI-assisted translation workflow can be than an old one. She wants a number with a named company behind it.

Anthropic's case study of Orange, a manga startup that delivers English-translated digital manga, supplies one. It reports that with Claude, Orange achieves 5-7x efficiency improvements over its existing processes. The comparison is against Orange's own earlier way of localizing manga, meaning adapting Japanese comics for readers in another language. When she puts the figure in her memo, she should attribute it to Anthropic's case study and tie it to Orange's manga work, since it describes that one company's results.